**I've got two sessions side by side in Claude Desktop and one looks faded. How do I swap what's in a pane, or get rid of one?**

The faded pane is the one without focus. In the Code tab's split view, which shows two sessions next to each other, focus belongs to the pane you opened or clicked last, and the other pane is dimmed. To change the session a pane displays, click inside that pane to give it focus, then click the session you want in the sidebar. To take a session out of split view, make sure its pane has focus and press **Cmd+Ctrl+W** on macOS or **Ctrl+Alt+W** on Windows. Don't confuse that with **Cmd+W** (**Ctrl+W** on Windows), which closes the session.